Hooks in Claude Code deterministically run logic at points in the agent lifecycle, and asking Claude to add a hook is a way to get started. Each hook attaches to a named event. Common patterns use `SessionStart` to dynamically load context each time you start Claude, `PreToolUse` to log every bash command the model runs, and `PostToolUse` to auto-format code after Write/Edit so that CI failures are prevented.